"How have you used AI today?" was a question that employees at the manager of Norway's sovereign wealth fund heard regularly from their leadership. Its purpose was to drive cultural adoption of AI during an organization-wide deployment of Claude. In its account of Norwegian Bank Investment Management (NBIM), Anthropic's financial services guide to building autonomous AI agents describes engagement from the CEO as critical.